Having built a grade sheet in Python, a teaching assistant finds that the saved file holds the formula text for each class average but no computed number. This is how openpyxl, the Python library for creating and editing Excel files, behaves: files it creates or modifies contain formulas as strings without calculated values, since openpyxl preserves formulas but does not evaluate them.

The xlsx skill in the excel-demo of anthropics/claude-agent-sdk-demos supplies a script, `recalc.py`, that computes the values using LibreOffice. It takes the Excel file as its first argument and an optional timeout in seconds as its second:

```bash
python recalc.py <excel_file> [timeout_seconds]
```

For a file named `output.xlsx` with a 30-second timeout, the call is:

```bash
python recalc.py output.xlsx 30
```

The assistant runs it after saving, so the averages get values.